**Scoping memo: three requests for hillclimb reporting work**

Three teams asked for help viewing eval results with the hillclimb report tooling from the Claude API skill. An adapter reads run data into the hillclimb state schema (v2), and a renderer turns that state into `report.html`. The work needed differs by team.

**Search team.** Their runs already sit in the `.claude/hillclimb/<flow>/` layout. The built-in adapter handles that layout, so no code is required.

**Billing team.** Their results are CSV exports in a directory structure of their own. They need one function that reads the exports and returns a dict matching the schema. After that they call `render.render(state)` directly; `build-report.mjs` contains the one-liner to follow. The renderer needs no changes, because it does not care where data originates. The only contract it shares with an adapter is:

```
adapter.load(path) -> dict
```

**Support team.** They use the lite report and asked for a dashboard of scores across rounds. The lite `report.html` has no dashboard, which makes this a valid reason to write a page by hand; a chart or an on-page diff would be too, and so would a guide that calls for a page. In follow-up it emerged that the team already has a viewer they like, and an existing viewer should be used in place of a new page. If they change their minds, the page will contain the dashboard alone and link to `report.html` for the remainder.

**Estimate.** Search needs nothing, Billing needs one adapter function, and Support needs nothing for now.